**What is the Velocity for Shopify plugin in the Claude marketplace for?**

Velocity for Shopify is a plugin listed in the Claude marketplace for managing the sales-rep side of a Shopify store through Velocity. Its listing names four areas that it handles: sales reps, teams, customer ownership and commissions. Velocity itself is described there as a Shopify app for B2B brands that sell through sales reps, so the plugin works with the reps, teams, customer assignments and commission data that a store keeps in Velocity. The plugin includes one connector, also called Velocity, and the marketplace page offers an "Add to Claude" button for adding it.